**I've heard Social Ads by OG is basically a reporting tool. True?**

No, reporting is only one part of it. The Claude marketplace listing for the Social Ads by OG plugin names five areas that it covers: campaigns, budgets, rejected ads, pixels and paid social reports across platforms. So cross-platform reports are there, but they sit alongside campaign and budget work, ads that a platform has rejected, and pixels. The listing describes the plugin as a way to create and manage ads as well as report on them, for TikTok, LinkedIn, Meta, Snapchat, Pinterest and Reddit.